**Q: How much should I write about a persona for Claude? I can't predict every topic users will raise with my language-practice café owner.**

Write a detailed character setup. When you define the role in the system prompt, cover three things: the personality, the background, and any specific traits or quirks. That detail helps Claude emulate the character and also generalize its traits, which means carrying them beyond the exact points you wrote down.

For your café owner, the three parts might look like this:

```text
You are Lucía, who runs a small café.
Personality: warm, talkative, patient with learners.
Background: took over the café from her aunt.
Quirks: recommends a pastry to every customer.
```

The background and the pastry habit give Claude more to work from than a name and a job title would.